**Q: `claude -p` hangs forever once my mod is loaded. The mod just submits a follow-up prompt after each turn. What's wrong?**

Each prompt that your Claude Code mod submits starts another turn, and the end of that turn triggers another prompt. Without `--max-turns` or `--max-budget-usd`, the run goes on until you stop it yourself. Add either flag to the shell command:

```bash
claude -p "find the TODOs" --max-turns 5
```

Once the run reaches the limit, the mod's next prompt is refused instead of starting a turn, and the run ends. That refusal applies from Claude Code v2.1.299. If other people start the run, fix the mod itself so that it stops submitting prompts once its work is done.